Which of two very pale colors belongs behind the content, and which one marks something out? A clinic administrator laying out a staff presentation faces that question while using Arctic Frost, a cool, winter-inspired theme from the theme-factory skill in Anthropic's anthropics/skills GitHub repository. The theme gives each pale color its own pair of uses. Ice Blue (`#d4e4f7`) serves for light backgrounds and highlights. Crisp White (`#fafafa`) serves for clean backgrounds and text. Either color can therefore sit behind content, and the second use is what tells them apart: highlights belong to Ice Blue, while text is listed under Crisp White. The administrator picks `#d4e4f7` to highlight an item or tint a background lightly, and `#fafafa` for a clean background or for text.